**Q: I have ten ticket categories, each with a short description. What's a good way to lay them out in a prompt for Claude?**

Encode them in XML. The Claude Cookbook guide "Classification with Claude" (May 19, 2024), whose Python code sets the model to `claude-haiku-5-5`, does this for its simple classifier because XML makes it easier for Claude to interpret the information. Each insurance category gets a `<category>` element containing a `<label>` and a `<content>` description. One category looks like this:

```python
import textwrap

categories = textwrap.dedent("""<category>
<label>Billing Inquiries</label>
<content> Questions about invoices, charges, fees, and premiums Requests for clarification on billing statements Inquiries about payment methods and due dates
</content>
</category>""")
```

The remaining categories, such as Policy Administration and Claims Assistance, follow the same pattern within that string. Encoding information in XML is a general prompting strategy for Claude, not one specific to classification.